An architect at a customs-paperwork software firm is reviewing a plan to keep retained Claude prompts from its importer clients in the firm's own bucket. Three details stand out. The Google Cloud environment runs VPC Service Controls, the chosen project is also used by a second Anthropic organization that the firm owns, and one team wants to call a regional endpoint.

Each detail is a reason to contact the Anthropic account team before going further with Enterprise Frontier Safeguards (EFS) on Claude models on Google Cloud (Google managed), which is in beta (Preview):

- The platform uses domain-restricted sharing or VPC Service Controls.
- Another of the platform's Anthropic organizations uses the project. This matters before linking, since a platform can't unlink a project itself.
- The platform wants a regional endpoint. The standard EFS regions cover the US multi-region, EU multi-region and Global endpoints.